**`/ultrareview` cost confirmation in Claude Code 2.1.330**

`/ultrareview` in Claude Code shows a cost confirmation, which version 2.1.330 (November 20, 2026) improved for Team and Enterprise plans. The confirmation began saying how much of the user's monthly spend limit is left, under one condition: the remaining amount is less than a review usually costs.